Before changing one of her company's identity setups, Amara needs to know which Claude access rules point at it. Her script downloads every rule in the organization and then throws most of them away in a loop that compares issuer values.

The Claude API can do that narrowing itself. List Federation Rules, `GET /v1/organizations/federation_rules`, takes an optional string query parameter named `issuer_id`, which limits the results to rules referencing that federation issuer:

```bash
curl "https://api.anthropic.com/v1/organizations/federation_rules?issuer_id=$ISSUER_ID" \
    -H 'anthropic-version: 2026-10-21' \
    -H "Authorization: Bearer $ANTHROPIC_API_KEY"
```

Amara puts the issuer's ID in `$ISSUER_ID` and deletes her comparison loop. Archived rules stay out of the results unless she also passes `include_archived=true`. The bearer credential has to be an OAuth access token with the `org:admin` scope, since Admin API keys are not accepted.